**Why new code in anthropic-sdk-python starts private**

Once a name is public, the Anthropic Python SDK has to keep supporting it. That ongoing commitment is why contributors are told not to make something public unless users need it, and to keep SDK-only helpers, constants and parameters private however handy exposure might be. Fresh modules, attributes and parameters are private until deliberately opened up. The dividing line is the underscore: whatever can be imported without one counts as public, documented or not.